Every question to an aquarium shop's care assistant is sent with the same 100,000-token species handbook, and the owner is paying full input price for it each time.

Prompt caching fits this pattern: the repeated text is written to a cache and later read back at a lower rate. On Claude Opus 5.6 (`claude-opus-5-6`), the rates and the cost for this handbook are:

| Operation | Per million tokens | Handbook |
| :-- | :-- | :-- |
| Regular input | $4 | $0.40 |
| 5-minute cache write | $5 | $0.50 |
| 1-hour cache write | $8 | $0.80 |
| Cache read | $0.20 | $0.02 |

A write costs more than regular input, so a cached handbook that is never read back costs more than an uncached one. The savings come from reads. These figures apply to Claude Opus 5.6; cache read prices differ by model.